**The ext-tasks repository**

`modelcontextprotocol/ext-tasks` is the GitHub repository that holds the full specification and documentation for MCP Tasks. Its address is https://github.com/modelcontextprotocol/ext-tasks. MCP Tasks is the Model Context Protocol extension for asynchronous execution of long-running operations, in which a server returns a durable task handle and the client polls for the outcome. Developers building Tasks support into an MCP client or server can find the complete definition of the extension in this repository.